# Boundary map: which systems a pause reaches

Pausing an agent on a self-hosted Claude Managed Agents server interrupts that agent's running sessions and refuses new work. Several neighboring systems follow their own rules, and each needs its own action.

| System | Behavior after the pause | Your action |
| --- | --- | --- |
| Container or pod | Background processes run until it ends. When a worker runs outside a container or pod, they can outlive the worker. | Stop the sandbox. |
| Git through the server | Transfers end within about 10 seconds. | Stop the sandbox to end them sooner. |
| Egress gateway | It can send credentials for 1 minute and keep connections for 2 minutes. | Stop the sandbox to end the traffic sooner. |
| MCP and custom tools | Calls already sent can finish, even if the history shows them as interrupted. MCP tool listings can retry. | Check the tool's own records. |
| Your application | It can start a custom tool call, even at `paused`. | Stop the application. |
| Web search and fetch | They can run without appearing in the history. | Check the tool's own records. |

Two cases need more explanation.

A coordinator is an agent that uses other agents as subagents. Its session isn't paused along with the subagent, its sandbox can keep its access, and the subagent's calls can start or finish even at `paused`. Listing the paused agent's sessions won't reveal these coordinator sessions. Look for sessions that have the agent in `agent.multiagent` (`Agent.Multiagent` in C# and Go), and pause each of those coordinators.

The database is the other case. Restoring it loses any pause request or forced stop that is newer than the backup, so agents can work again.